Some features in a Claude Enterprise organization are fixed on or fixed off, and nothing in organization settings changes that state. Anthropic may force a feature in either direction under the terms of the organization's contract. Such a forced state is called a platform-level override, and it is listed first in the feature access chain, ahead of the organization toggle, custom roles, and each member's own settings.